**Q: Slightly embarrassing: I was asked to audit our Claude Sonnet 5.5 app for preserved thinking and have no fixes to propose. Did I fail?**

No. "No changes recommended" is a successful result, on two conditions: the captured slice of conversations replayed thinking on most turns, and no thinking was dropped. Preserved thinking on the Claude API checks that the `system` prompt, `tools` and earlier messages match what each `thinking` block's `signature` recorded, and integrations that change nothing already sent never notice the check. Verify the coverage condition before reporting, since a slice that rarely sent thinking back gave the check little to test. If both conditions hold, state the outcome plainly in the report.